Rafael likes short code. While tidying his Claude Code add-on, he saved an object in a local variable to avoid retyping a prefix, and now the check fails with `$.ui is used as a value`.

The add-on is a mod, a Claude Code plugin (v2.1.287 or later) whose hooks receive the mods API as `$`, organized in namespaces such as `$.ui`. Claude Code finds a mod's API calls by static analysis, both when loading it and in `claude plugin validate`. For that to work, each call must be written in full: `$`, the namespace, then the method.

```javascript
// Fails validation
const ui = $.ui

// Calls written in full
$.ui.invalidate('ui.render')
$.store.get('notes')
```

Neither `$` nor any of its namespaces may be assigned to a variable, destructured, or indexed with a computed name. Rafael deletes the variable and spells out each call.